**Preserved thinking and accidental changes**

Preserved thinking can fail in a Claude API harness whose code never sets out to edit history. The check requires the resent `system` prompt, `tools` and earlier messages to match a `thinking` block's `signature`, on models such as Claude Fable 5.2 and Opus 5.5+, regardless of why they differ. A system prompt re-rendered between requests changes sent content. So does a tool list that expands when a plugin connects, and so does a lossy round trip through the application's own message types.